`OTEL_LOG_USER_PROMPTS` is a Claude Code environment variable that controls whether the text a user types as a prompt appears in OpenTelemetry traces and logs. It is disabled by default, so prompts are redacted. A value of `1` includes the prompt text:

```bash
export OTEL_LOG_USER_PROMPTS=1
claude
```

Claude Code accepts the variable from the shell, from user settings, or from managed settings. A value placed in project or local settings is ignored, with one exception: values that turn the option off are still honored there.